Deleted sessions never appear in the remote session results of the Claude Enterprise Compliance API. Those that do appear are in one of five states: `pending`, `active`, `paused`, `archived` or `failed`. A client that fetches transcripts after listing sessions should expect a 404 from the messages endpoint for any session in the first state, which is being provisioned and has no transcript until that finishes. The state is reported in each session's `status` field.